Amounts such as `"0.033"`, `"12,233"`, `"264K"` and `"1.2M"` on the arrows of a TRES Finance transaction diagram follow four size bands. Below 1, up to 4 significant figures are kept. From 1 upward, the value is rounded to no more than 2 decimal places. At 1,000 and above it becomes a K abbreviation or a comma-separated integer, and at 1,000,000 and above it takes the M form with one decimal. These bands are rules of `tres-tx-story`, a skill in the TRES Finance plugin for Claude Code.